**Pair-group policy in Claude apps gateway: copy the teams' other settings**

A pair-group policy, such as the one matching `team-platform-and-data` under `managed.policies` in `gateway.yaml`, needs more than a combined `availableModels` list. It is listed above the single-team policies, and Claude apps gateway applies the first matching policy by default. The administrator should look at the `team-platform` and `team-data` policies and copy any other settings they define into the pair's policy.